The graphing skill in Anthropic's claude-tag-data-viz plugin gives Claude four steps for making a chart. First, look at the data and decide what chart it deserves. Second, infer colors from context. Third, write a short script in the scratchpad that imports chartkit (the skill's helper kit), builds the figure with plain matplotlib or, for interactive output, a Recharts component, calls `finish` to add the title and caption frame, and saves. Fourth, render the chart and look at the result.